A newly onboarded user of a legal plugin may not know what to do first (the cold-start problem) and may not know what the plugin can do (the value-prop problem). Anthropic's commercial-legal plugin, in the claude-for-legal repository, addresses the two with a single question asked after setup, "Want to see what I can help with?", followed on a yes by a concrete, tailored list of capabilities. Someone who has already named a first task in the interview doesn't get the offer. This instruction is part of the plugin's `cold-start-interview` skill.